**What `navigate` expects from your executor**

`navigate`, a member of the Claude API's browser use tool (`browser_toolset_20260801`), receives a `url` that is an `http` or `https` address or a history keyword: `"back"`, `"forward"` or `"reload"`.

```json
{ "url": "reload" }
```

The executor, your code that drives the browser, should treat a URL lacking a scheme as `https://` and return an error result for any other scheme. Use a URL parser for that check, not a string prefix; the API doesn't filter URLs. Reply with a short acknowledgment, adding a `browser_state` block if the tab's URL or title changed.